**Q: I'm new to pulling state Medicaid manuals for Anthropic's healthcare fraud-detection skill. Am I right that plain curl works for most states?**

Yes. According to the skill's REFERENCE-DATA.md in anthropics/healthcare, about 30 of the 51 state sites publish Medicaid policy as per-chapter or per-service PDFs that `curl` can download directly. Examples include TX, FL, PA, IL, NC, VA, WA, AZ and MA, and the URL pattern for each sits in that state's `state-policy/<st>.json` config. Michigan and Wyoming also work with `curl`, but they differ in layout: each publishes one monolithic PDF, and its chapters are `#page=` anchors inside that single file rather than separate downloads.